**If I call `compactBeforeNextTurn()` while Claude has tool calls pending, does the summary wipe them out before they run?**

No, because the call only schedules the compaction. In the Anthropic TypeScript SDK's tool runner, with the `compact-2026-09-04` beta, the order is:

1. The current turn finishes, including any tool calls. A turn that was paused with `pause_turn` is resumed and finished first.
2. The runner requests a summary.
3. It replaces its message history with the compaction response that the API returns.
4. The loop carries on.

You can also call `runner.compactBeforeNextTurn()` before you start iterating. The compaction is then the runner's first request, with one exception: if a paused turn has to be finished, that happens before the compaction.